The Consensus Estimates Table is a single table, labeled as a figure, on page 2 of the report produced by S&P Global's earnings-preview-single skill. Its columns are Metric, Consensus, Our Estimate and y/y Change. Its rows are Revenue, EPS, Gross Margin and Operating Income, plus 2-3 KPIs that matter for the particular company, such as comp sales, eCommerce growth or membership revenue. The skill makes this table the report's only place for guidance and estimates and says not to repeat estimate data elsewhere.